A message reaches a small painting company: "Need a quote for painting." The owner cannot tell whether the job suits her crew, and her instinct is to send back a list asking about size, location, budget and timing.

The speed-to-lead skill in Anthropic's Small Business plugin sorts inbound leads into buckets (Qualified, Hot, Unclear, Out of scope) and would treat a message like this as Unclear. It tells Claude to ask one question only, the one that resolves which bucket the lead belongs in. The skill's reason is that a four-question form loses the lead, "which is the exact opposite of the point."

Its worked example reads:

```
Hi Sam,

Happy to help with this — one thing I need first: is this for a commercial
building or a house? Changes who I'd send and what it runs.

Thanks, Ray
```